Every time Aisha, a bookkeeper for a furniture shop, gets a table from an AI tool, it arrives as plain comma-separated text. She then rebuilds the price lookups, recolors the overdue rows, and splits the data across sheets herself.

Claude Cowork removes that repair step. It can generate Excel files with working VLOOKUP formulas, conditional formatting, and multiple tabs, not just CSVs that need fixing. Cowork is Claude's agentic way of completing multi-step tasks with file access, offered on paid plans.

Aisha starts a Cowork task and describes the workbook: "Build an Excel file with one tab for orders and one for prices. Use VLOOKUP to pull each price into the orders tab, and use conditional formatting to highlight overdue invoices." Creating files uses more of her usage than asking a quick question does.